**I overrode the model on my multiagent session, so all the sub-agents should pick it up too, right?**

Only some of them do. In a Claude Managed Agents (beta) multiagent session, a coordinator agent works with a roster of agents. Overrides passed through `agent_with_overrides`, the session-creation form that replaces parts of an agent's configuration for one session, reach the coordinator and its `{type: "self"}` copies. Roster agents that are referenced by ID are untouched: they always run with their own as-created configuration.

Suppose you override `model` or `tools` when creating the session. The coordinator and every `{type: "self"}` copy use the replaced values, while a roster agent listed by its ID keeps the model and tools that it was created with.